**Default-enabled members and `configs`**

All 17 members of `computer_toolset_20260801`, the Claude API computer use toolset, start out enabled, and `zoom` is no exception. An environment that can't produce zoom images should withhold that member through the toolset's `configs` parameter instead of leaving it on and answering with errors:

```json
{
  "type": "computer_toolset_20260801",
  "configs": { "zoom": { "enabled": false } }
}
```

Should Claude call a member that you withheld or never implemented, answer that block with a `tool_result` that has `is_error: true`.